**Prompt review: an incident postmortem request for Claude Cowork**

Submitted prompt:

```
Write up what happened in INC-4417.
```

**Comment 1: name the inputs.** The author has connected Slack, Zendesk (through a custom connector) and the optional GitHub connector, with permissions and access under their own control. The prompt uses none of them deliberately. Slack holds the war-room channel's status updates, decisions and timestamps. Zendesk holds the tickets opened during the impact window. GitHub can list deploys and merged changes from the 24 hours before the incident began.

**Comment 2: ask for a number.** Requesting how many customers were affected and for how long forces a figure that can be used when discussing SLA credits.

**Comment 3: ask for quotes.** Zendesk tickets contain the customer's own words, and the affected-customer voice is the part leadership pays attention to. Request it explicitly.

Suggested replacement:

```
Draft the customer-facing incident review for INC-4417. Pull the war-room thread, tickets from the impact window, deploys from the prior 24 hours, and direct customer quotes. Reconstruct the timeline, quantify how many customers were impacted and for how long, and write the first cut in our template with recommended remediation owners.
```

**Comment 4: separate internal from external.** The author mentioned that engineers also want to see which deploys are under suspicion. One run can produce both documents if this line is added:

```
write an internal appendix with the suspect deploys; keep the customer doc to impact and remediation
```

With that addition, the suspect deploys go in the internal appendix and the customer document covers impact and remediation.